**Q: Is an ordinary container enough isolation for an LLM agent hunting vulnerabilities?**

It depends on what runs inside it. Anthropic's guide "Using LLMs to secure source code" (May 27, 2026) advises matching isolation to your threat model. Containers are fine for the discovery agent, the one that reads code looking for bugs. The target application and its proofs of concept (PoCs, the scripts or inputs that demonstrate a finding) call for more: a microVM such as Firecracker, or a full VM, with egress locked down so that nothing can reach your production systems. The guide also says credentials should never be available to the agent, and it names `~/.aws`, `~/.ssh` and `.env` as examples.